# Reference card: which retries follow a Claude refusal

Fallback credit is a Claude Platform beta (header `fallback-credit-2026-07-01`) for retrying a refused request on another model. Recovery code can queue up to three retries, and it moves to the next one when the API answers with a 400 error.

- **C**, the continuation: the original messages plus the partial response, with the credit token.
- **T**: the original request again, with the token.
- **N**: the original request again, with no token.

C and T are billed at cache read prices when the token is redeemed, and those prices depend on the model. N forfeits the credit and costs the normal price.

Three properties of the refused response select the retries:

| `fallback_credit_token` | `fallback_has_prefill_claim` | `server_tool_use` or `mcp_tool_use` in content | Queue |
|---|---|---|---|
| set | anything but `false` | no | C, T, N |
| set | `false` | no | T, N |
| set | anything but `false` | yes | C, T |
| set | `false` | yes | T |
| not set | not consulted | no | N |
| not set | not consulted | yes | empty |

The first two columns are fields of `stop_details`. The token enables C and T together, a `false` flag removes C, and server tool blocks remove N, which would run the tools again.

"Anything but `false`" includes a flag that is absent. Some cloud platforms can omit it, so absence must not cancel the continuation. In the Python SDK, with `details = response.stop_details`, the test reads:

```python
if details.fallback_has_prefill_claim is not False:
```

The bottom row sends nothing. With no token and with server tools already run, no retry qualifies, and the application is left holding the refused response.